**When your organization's MCP definition overrides yours**

Local scope normally has the highest precedence among duplicate Model Context Protocol (MCP) server definitions in Claude Code, ahead of project scope, user scope, plugins and claude.ai connectors. One source outranks all five. On Claude Code v2.1.259 or later, if a definition from any of them duplicates a server your organization provides, the organization's version is the one that connects. Organizations provide such servers through the `managedMcpServers` managed setting.